An automated visual test for a museum's membership portal compares computed colors against expected values. The engineer writing it has been sampling hex codes from a screenshot of the white "Sign in with Claude" button and isn't confident in them.

Exact values exist. The light Claude button for Claude Platform OAuth uses these colors:

| Part | Light button |
| --- | --- |
| Background | `#FFFFFF` |
| Text | `#141413` |
| Border | `#87867F` |
| Background on hover | `#F5F4ED` |
| Logo | `#D97757` |

The test can assert them as constants, because the colors may not be customized: a site changes only the button's size and whether it is light or dark. The light version is what the `claude-button` class gives on its own. The same design serves the Linked billing button. Because Claude Platform OAuth is a beta, details can change, and it might not be suitable for production use.